"It only handles one request and one complete response," the network administrator says about the relay in front of a city library's reference-desk agent. That explains why the agent has never answered a single question: the relay rejects any call whose reply arrives piece by piece.

The agent runs on self-hosted Claude Managed Agents, and the relay is its model gateway. A model gateway that refuses streamed calls makes every turn fail for as long as streaming is on.

The preferred fix is on the gateway: make it accept streamed calls. If the administrator can't do that, the developer turns off streaming. First raise the read timeouts of the gateway and its proxies to match `limits.model_call_timeout` (20 minutes by default). A server on another provider must drop settings that `gateway` doesn't accept, or it won't start, and then switch to `gateway`. Last, set `inference.gateway.streaming` to `false` and apply the change.